**I've set up a few connectors on my own claude.ai account. If I give Claude Tag a job in a team channel, can it use those, or only what the company set up?**

It can use yours, once you give permission. Claude Tag normally acts in Slack channels with its own service accounts, which an organization Owner provisions. For a task that you hand it in a channel, Claude can also draw on your personal claude.ai connectors, but only after you allow it. Until you have allowed that, your connectors aren't used for the channel task. One-to-one DMs work differently: if you have connected a Claude account, a DM session runs on your own claude.ai account with your personal connectors.